**Setting up a small Java class whose only job is posting user messages to a Claude Managed Agents session. What do I put in the import block?**

Two model classes, both from the package `com.anthropic.models.beta.sessions.events` in the `anthropic-java` SDK:

```java
import com.anthropic.models.beta.sessions.events.BetaManagedAgentsUserMessageEventParams;
import com.anthropic.models.beta.sessions.events.EventSendParams;
```

`EventSendParams` builds the request passed to `client.beta().sessions().events().send(...)`, and `BetaManagedAgentsUserMessageEventParams` builds the user message that goes inside it. Watch the trailing `.events` in the package name. `SessionCreateParams`, which starts a session, sits one level up in `com.anthropic.models.beta.sessions`, so copying that path for these two classes gives you the wrong package. The `beta` segment matches the `client.beta()` namespace where Managed Agents calls are made.